**Both of the last two runs returned `descriptive` for a control where we held a missing-activity placeholder. Does my analyst need a ticket? (Compliance API, daily Security posture check.)**

No ticket is needed. That placeholder is the row 10 kind, which stands in for an activity that your SIEM lacks while the endpoint shows an attestation. It resolves once two runs in a row do not show the attestation, and that normally gets flagged for review. Three cases skip the review: both runs show `descriptive`, a newer stored activity explains it, or an unresolved row 10 mismatch for the control explains it.

Count carefully: a run that did not read the organization, or that shows `not_evaluated`, neither counts toward the two runs nor restarts them.